**Minimal agent file with built-in tools, please**

*Need a working example for a self-hosted Claude Managed Agents server. Which model and tools lines does the quickstart use?*

The quickstart defines its agent in a Markdown file named `quickstart-agent.md`:

```markdown
---
name: Quickstart agent
model: claude-opus-5-6
tools:
  - type: agent_toolset_20260401
---

You are a helpful assistant.
```

The frontmatter, the block between the `---` lines, sets the name, the `claude-opus-5-6` model and a tools list with one entry, `agent_toolset_20260401`. The body is a single sentence. An agent made from this file has the built-in tools and runs them without asking you first. On the Docker Compose development stack those tools run in containers on your host, so use a machine that holds nothing you need to protect.